**Local code execution permission**

**Local code execution** is the custom-role permission that an Enterprise member needs to run Claude Science code on their own computer. Running directly on a Mac, Windows PC, or Linux computer takes three more permissions alongside it: **Claude Code**, **Claude Code cloud sessions**, and **Claude Code remote control**. These role permissions apply in Enterprise organizations that use custom roles and are turned on in addition to the organization's Claude Science settings.